**Briefing: Website Generator by B12**

Website Generator by B12 is a plugin listed in the Claude marketplace on claude.com. Its listing says it can build a website or web app in minutes, and it names four kinds of work that go into the result: generating the site, designing it, writing its code, and creating its copy, meaning the text that visitors read. The plugin is powered by B12, and the listing gives hello@b12.io as the contact address.

The listing also calls the plugin the Website Generator MCP and makes a second claim about it. In B12's description, it allows a user to create a website or web app that is professional, engaging and user-friendly, using AI, and to do so in seconds. The two time frames, minutes in one sentence and seconds in the other, both come from B12's own wording on the marketplace page.

The plugin's listed tool set is small. Only one tool appears on the listing:

```
generate_website
```

Getting started requires two pieces of information from the user. The first is a name for the project or business. The second is a description of what to build, which the listing suggests can cover things like goals and structure.